`output_config: {effort: ...}` is where a Claude API request sets the effort parameter. The `effort` key is nested inside the `output_config` object:

```
output_config: {effort: ...}
```

Its job is to adjust the tradeoff between thoroughness and token efficiency. Values include `medium` and `max`. Agent developers reach for it when they want to move that tradeoff in either direction, after checking that their model supports the parameter.